"Forget that I liked floral prints," a shopper tells a personal-styling app. The agent removes the note, and the developer wants to show "Forgotten" immediately.

That label would come too early. In Claude Managed Agents (beta) on a self-hosted environment, the agent deleted only the sandbox copy. The memory store, which holds the lasting copy, loses the memory when two conditions hold: the worker's `memory_sync_deletions` option (the Python name on `EnvironmentWorker`) is `"enabled"`, which is the default, and a later sync finds the file still missing.

Three events carry no deletions: the upload that an SDK worker makes when the session goes idle, a graceful worker stop mid-session, and stopping the session's work item. After any of them, the floral-print memory remains in the store unless a previous sync had already removed it.